**Design note: tracking workflow run state from Managed Agents events**

Our client shows the state of each dynamic workflow run in a Claude Managed Agents (beta) session. A run is multi-thread work started by the session's agent. A fixed sequence of running, then ended, is too narrow a model, so each status event overwrites the stored state in this Python tracker:

```python
STATE = {
    "workflow_run.status_running": "running",
    "workflow_run.status_idle": "paused",
    "workflow_run.status_ended": "ended",
}

def record(states, run_id, event_type):
    if event_type in STATE:
        states[run_id] = STATE[event_type]
```

**Any first event is valid.** A model request already in flight when the budget pauses the session's runs can start a new run, and that run's first status event might be `workflow_run.status_idle`, with no `status_running` earlier.

**Pauses repeat.** Running and idle events can alternate several times over one run's life.

**Paused can go straight to ended.** No `status_running` comes between them, so the end also closes the pause. One route is `timeout_error`, because a pause might not stop the run's lifetime from passing.

**Ended doesn't mean the session is idle.** The session usually remains `running` while the agent takes its turn on the run's ending notice. A `requires_action` or `retries_exhausted` idle may precede that turn, and the budget or an interrupt may hold the notice.

**The stream isn't always complete.** An accepted archive stops every open run with `result.type: "stopped"`, yet the matching `workflow_run.status_ended` and any open phase's `phase_ended` are readable only by listing the session's events. After an accepted delete, no `workflow_run` event marks the end, so the tracker closes those entries itself.